**Claude availability in Oceania**

Claude can be accessed in fifteen locations in Oceania: Australia, Fiji, Kiribati, the Mariana Islands, the Marshall Islands, Micronesia, Nauru, New Zealand, Palau, Papua New Guinea, Samoa, the Solomon Islands, Tonga, Tuvalu and Vanuatu. They are part of the list of supported locations that Anthropic publishes in the Claude Help Center.